# Comparing three `400` messages from an LLM gateway in Claude Code

A `400` from an LLM gateway, the proxy between Claude Code and the model provider, can have unrelated causes. The wording identifies which one applies.

| Message | What it depends on |
| :- | :- |
| `Input tag 'adaptive' found` | The upstream model build |
| `Input tag 'advisor_20260301'` | Claude Code v2.1.275 and tool type validation |
| `prompt token count of N exceeds the limit of M` | The gateway's context limit |

The first two look alike but need different fixes. An error naming `adaptive` or `thinking` means the upstream build refuses adaptive reasoning, which Claude Code asks for on Claude Opus 4.6, Claude Sonnet 4.6, Claude Haiku 5.5, Claude Fable 5, and later models. Upgrade the upstream, or on Opus 4.6 and Sonnet 4.6 set `CLAUDE_CODE_DISABLE_ADAPTIVE_THINKING=1`.

The advisor error came from a gradual rollout on v2.1.275, when requests included an advisor tool declaration, free of conversation content, even with the advisor off. It broke every request at gateways or upstreams that validated tool types and passed harmlessly through gateways that forwarded body fields unchanged. Set `CLAUDE_CODE_DISABLE_ADVISOR_TOOL=1` on that version, or move to v2.1.276 or later, which sends the entry behind an `ANTHROPIC_BASE_URL` gateway only when the advisor is on.

The third message is a rewritten upstream error from a gateway whose context is smaller than the model's native window. If Claude Code doesn't recognize it as a too-long error, no automatic compaction and retry follows. Use `/rewind` to pick the first prompt that failed and restore the conversation, clear the input, and run `/compact`. Rewind further if that also fails.